Not every implementation in the open-source Claude for commerce blueprint offers the same platform options. Amazon Bedrock, Microsoft Foundry, Claude Models on Google Cloud (Google managed), and a gateway of your own are choices for two of its three paths, namely the Messages API runtime and the Claude Agent SDK runtime. The remaining path for its shopping and merchant agents runs on the Claude API, and that path is Claude Managed Agents.